After an afternoon of refining, Olumide has a final set of pass criteria for his grant-abstract skill. It sits in a loose note on his desktop, and he expects to lose track of it within a month.

These criteria are an eval, a reusable way to tell whether a skill did a good job, and the Claude Academy course AI Fluency for Scientists (beta) has learners save the eval with the skill itself. In the chat where he ran and graded the skill, Olumide sends:

```
Add the final eval to the end of my [name of your skill] skill, under the heading “How to check the result.” Then show me the instructions.
```

The last sentence makes Claude display the skill's instructions, so he can confirm that the eval now appears at the end.